**Q: Hi, I'm new to Managed Agents. My agent's `web_fetch` config came back with `"url_sources": null`. Does that mean it has nowhere to get links from, so it can't fetch anything?**

It means the opposite. The `url_sources` field says which sources contribute URLs that the `web_fetch` tool may fetch. A null value shows that the field was never set, and in that state every source is allowed.

When it has been set, responses always give `url_sources` in object form. The object has three members: `client_tool_results`, `server_tool_results` and `user_input`. Your parser therefore needs to handle two cases, an object or null. The field sits in the `web_fetch` entry of the `agent_toolset_20260401` toolset's `configs`, in the agent returned by the beta endpoint `POST /v1/agents` (header `anthropic-beta: managed-agents-2026-04-01`).